**`AgentDefinition` fields added in 0.1.49 and 0.1.51**

`AgentDefinition` in the Claude Agent SDK for Python grew by six fields across two releases. Version 0.1.49 added `skills`, `memory` and `mcpServers`. Version 0.1.51 followed with `disallowedTools`, `maxTurns` and `initialPrompt`. The multi-word names among them are spelled in camelCase even though the SDK is written for Python, so the field is `mcpServers` and `maxTurns` exactly as shown.